**Q: We named an MCP tunnel route `docs_mcp`, and its requests all end in `tls handshake failed`. We have a wildcard certificate, so any name should be covered, right?**

A wildcard certificate doesn't cover an underscore, so that name can be the cause. On an MCP tunnel in Claude Enterprise, the repeating line means that Anthropic rejects the proxy's certificate. Fix it in three steps:

1. Rename the route with hyphens, such as `docs-mcp`.
2. Apply the change to your install.
3. Add the connector with the new URL.

The third step is required because the connector URL changes with the route name: its subdomain has to match a route.